**Decision guide: embedding Zoom Contact Center in an external website**

This guide follows the `contact-center/web` skill of the partner-built Zoom plugin, a Claude plugin kept in Anthropic's knowledge-work-plugins GitHub repository.

**Which integration mode applies?** The skill recognizes three for Zoom Contact Center on the web. They are a Contact Center App inside the Zoom client, an external website embed, and Smart Embed. The remaining questions assume the second mode, the external website embed.

**Which pattern does the embed use?** According to the skill, an external website embed has two patterns available:

- the Campaign SDK and web scripts, known as the `zoomCampaignSdk` pattern
- the video client initialization pattern

**Does the site call the campaign SDK?** If it does, a hard guardrail applies: calls to the campaign SDK must be gated behind `zoomCampaignSdk:ready`. The skill states this rule specifically for the campaign SDK. The two identifiers look alike but play different roles in the skill, since `zoomCampaignSdk` names the integration pattern and `zoomCampaignSdk:ready` is the gate that calls wait behind.

**Is the embed failing?** Another hard guardrail sets the order of investigation. CSP (Content Security Policy) and allow-list settings are to be validated first, and logic is debugged only after that. The skill's exact words are "Validate CSP and allow-list settings before debugging logic." Unlike the gating rule, this one is not limited to the campaign SDK in the skill's wording.